Five of the empty stubs in the Zoom plugin's session-join example for the Zoom Video SDK on Linux deal with live transcription. In the example's `BotDelegate` class, status goes to `onLiveTranscriptionStatus` and errors go to `onLiveTranscriptionMsgError`. Messages have three callbacks: `onLiveTranscriptionMsgReceived`, plus two that take an `ILiveTranscriptionMessageInfo*`, namely `onLiveTranscriptionMsgInfoReceived` and `onOriginalLanguageMsgReceived`.

```cpp
virtual void onLiveTranscriptionMsgInfoReceived(ILiveTranscriptionMessageInfo*) override {}
virtual void onOriginalLanguageMsgReceived(ILiveTranscriptionMessageInfo*) override {}
```